**Q: Scope for applying a template to Zoom Phone common areas?**

It is `phone:write:apply_template_to_common_areas:admin` or `phone:write:apply_template_to_common_areas:master`. Those two strings are what the partner-built Zoom plugin for Claude, in the anthropics/knowledge-work-plugins repository, lists for the endpoint "Apply template to common areas" in its granular OAuth scopes reference, a file that maps Zoom API endpoints to OAuth permission strings. No other endpoint in the Common Areas table shares this scope. It is distinct from `phone:write:common_area:admin` and `phone:write:common_area:master`, which the reference lists for adding a common area and for generating activation codes.